# Worked example: more reviewers for large pull requests in Claude Approvals

A team wants changes under `src/` to take two people when a pull request touches more than 50 files, and one person otherwise. The rules go in `.claude/approvals.yml`, the Claude Approvals policy file.

**Write the condition.** A condition is `true`, `false`, or one double-quoted string with a fact's or a classifier's name on the left. The operators are `=`, `!=`, `<`, `<=`, `>`, and `>=`. Here the condition is `"pr/files_changed > 50"`.

**Pick the right count.** `pr/files_changed`, `pr/files_added`, and `pr/files_removed` count over the whole pull request. The `rule/` versions (`rule/files_changed`, `rule/files_added`, `rule/files_removed`) count only among files that the rule's `paths` match, and `"rule/files_changed = pr/files_changed"` compares the two scopes. `pr/diff_lines` measures changed lines in the whole pull request, but one binary file, such as an image, can push it above any number you set.

**Pair the rule.** A rule with an `if` key applies only while its condition is true. Add a second rule for the same files, with a `verdict` and no `if`, which still applies when the condition is false.

```yaml
version: 1
rules:
  - purpose: "A large change takes two people."
    paths: ["src/**"]
    if: "pr/files_changed > 50"
    verdict: { claude: comments, seats: 2 }
  - purpose: "Every change takes one person."
    paths: ["src/**"]
    verdict: { claude: comments, seats: 1 }
```

A 60-file pull request that changes `src/` takes two people, and a 10-file one takes one. To extend the condition, join parts with `AND` or `OR` in capitals, using parentheses to mix the two. Classifier tests such as `claude/code_review = pass` or `repo/change_risk <= medium` can be parts too.